Hana, a QA lead, finds that Claude can summarize merge requests in her GitLab project but fails when asked to act on a pipeline. A colleague suggests handing Claude's account the highest role available and moving on.

With Claude Tag's GitLab connector, Claude acts as a dedicated GitLab account, and the role granted to that account in a group or project determines which API calls succeed. The right choice is the lowest role that covers what Claude should do. Reading code and browsing issues and merge requests needs less than creating issues, posting review comments, or acting on pipelines.

Hana lists the tasks she wants, checks GitLab's permissions reference (https://docs.gitlab.com/user/permissions/) for what each role allows, and grants the lowest one that fits. She also confirms that the account's token has the `api` scope, which acting on pipelines requires.